**API requests that resolve to AWS IP ranges**

Allowing Anthropic's inbound ranges, such as `160.79.104.0/23`, does nothing for API requests sent through Claude Platform on AWS. Those requests go to the cloud provider's endpoint, whose addresses fall within AWS IP address ranges. The hostname includes the AWS region of your workspace in place of the `{region}` placeholder: `aws-external-anthropic.{region}.api.aws`.